Doppel, a Claude-powered social engineering defense platform, brings together three defenses, according to its Claude Marketplace listing. Digital Risk Protection is the part that dismantles attacker infrastructure. Email Security has the job of defending the inbox. Human Risk Management hardens the people and agents whom attackers target. Each of the three addresses a different place where a social engineering attack can be countered.